Prosper Global, a global humanitarian organization running more than 200 programs across 35+ countries, works with a wide range of partners that are mostly local. When Anthropic asked where the organization's Claude deployment goes next, Nayid Orozco, its AI Solutions and Delivery Manager, pointed to those partners. Orozco said Prosper Global sees real opportunity in helping them access and use AI too, and not only in using AI itself.